Small text, icons and buttons can be inspected more closely in the browser toolset of Anthropic's beta Messages API by requesting an enlarged crop of part of the viewport. Four numbers define the crop, no more and no fewer (`minItems: 4, maxItems: 4`), ordered [x0, y0, x1, y1] in a field called `region`. They are viewport pixels, matching the coordinates of a full screenshot. With an optional `tab_id`, this is the whole input of the `zoom` tool.

```json
{"region": [0, 0, 320, 180]}
```